# Review Memo: Checking a Plugin's MCP Configuration

**Subject:** What to inspect in a Claude Code plugin that bundles a Model Context Protocol (MCP) server, following the `mcp-integration` skill in Anthropic's plugin-dev plugin (anthropics/claude-plugins-official).

**Configuration.** The skill's checklist has six items, which a reviewer can put as questions:

- Is the server type specified as stdio, SSE, HTTP or ws?
- Are the type-specific fields complete, meaning `command` or `url`?
- Has authentication been configured?
- Are the environment variables documented?
- Do connections use HTTPS or WSS rather than HTTP or WS?
- Do paths use `${CLAUDE_PLUGIN_ROOT}`, the variable the skill recommends for portable paths?

**Security and documentation.** Among its best practices, the skill calls for secure connections and rejects plain HTTP. Its own contrast is:

```json
✅ "url": "https://mcp.example.com/sse"
❌ "url": "http://mcp.example.com/sse"
```

Credentials must never be committed to git. The author is also expected to document both the required environment variables and the setup itself.

**Tool permissions.** Look at the `allowed-tools` field of each command, where MCP tools are pre-allowed. The skill favors naming tools individually, as in `"mcp__plugin_api_server__read_data"`. An entry such as `"mcp__plugin_api_server__*"` pre-allows every tool through a wildcard, which the skill warns against.

**Further detail.** Three reference files ship with the skill. Questions about a server type go to `references/server-types.md`, a deep dive on each one. `references/authentication.md` treats authentication patterns and OAuth, and `references/tool-usage.md` explains how MCP tools are used in commands and agents.